The plan at a local sports site was simple: connect the company's AWS key to the busy workspace behind its match-recap writer, and expect everything stored there to move under that key.

Customer-managed encryption keys (CMEK) don't work retroactively. On Claude Platform, data already in a workspace stays under Anthropic's key, not the customer's AWS KMS key. A new workspace is therefore the ideal place to attach the key. Whichever workspace is picked must be one that retains data. The choice deserves thought, because attaching a key can't be undone: it can't be removed from the workspace or replaced.

The developer revises the plan to use a new, data-retaining workspace for the recap writer. An organization on Claude Enterprise has a different item to check: CMEK turns off or changes some features there, and it should know which ones before starting setup.